Following onboarding notes that a former colleague left behind, Beatrix, a new hire at an accounting software firm, looks for a Claude Code planning feature that the notes mention by name. She has just installed a current version and cannot find it anywhere. She wonders whether her installation is incomplete.

The feature in the notes is ultraplan, and her installation is not the problem. Claude Code 2.1.222 removed the ultraplan feature; the changelog entry for that release reads "Removed ultraplan feature". Instructions that rely on ultraplan describe Claude Code as it was before 2.1.222. Beatrix can stop searching for it and flag that step of the onboarding notes as out of date for the version she installed.